**Q: Omnicasa plugin for Claude: which server does it talk to?**

It talks to `mcp.omnicasa.com`. The Omnicasa plugin in the Claude marketplace includes a connector, also named Omnicasa, and that connector connects to `mcp.omnicasa.com`. Omnicasa is a real estate CRM, and the plugin is for working with its agenda, properties, contacts, tasks and messages in Claude after you sign in with your Omnicasa account. The connector is one part of the package, listed under "What's included" next to three skills: `daily-briefing`, `listing-texts` and `omnicasa-basics`.